Before designing a Japanese-and-French assistant around Managed Agents, check which platform will host it, because four of them list no Managed Agents route to Claude's multilingual support. Microsoft Foundry is one. Claude Models on Google Cloud (Google managed) is another, and the remaining two are Amazon Bedrock (bedrock-runtime) and Amazon Bedrock. Any Claude model can still work across languages on each of them, and the single API listed for doing so is the Messages API.